**`streamHandlerExecutor` needs a different bounded pool than `completionExecutor`**

`streamHandlerExecutor` runs the handlers of async streams in the Anthropic Java SDK, and every async stream keeps one of its threads until the stream ends. `completionExecutor`, available in the latest SDK version, sets the executor that starts async requests, processes responses and runs chained callbacks. Don't pass the same bounded executor, meaning one with a limit on its threads, to both. A few streams could take every thread and delay all the other async calls.